Uploaded files, downloads and saved tool results used to be attached again to a Claude Code conversation after it was compacted. Release 2.1.333 of Anthropic's coding tool ended that re-attachment, and Claude can instead read any of those items again at the point where it needs one. The changelog lists this as a change to compaction.